**Checklist of non-default setups that make upgrades longer?**

*I inherited a self-hosted Claude Managed Agents deployment that my predecessor tweaked a lot. Which of those tweaks mean more work each time we move to a new release?*

Five customizations add a step, and they add it at every upgrade:

1. A separate database role for migrations, on Kubernetes or Docker Compose.
2. The egress gateway on Kubernetes.
3. Your own sandbox image on Kubernetes.
4. The Files API on Kubernetes, if you copy files in and out of sandboxes.
5. Agent identity on Docker Compose.

The first needs a grant setting so that the servers get privileges on new tables. The three Kubernetes-only items each need an image built and pushed. Agent identity needs its key directory copied and your `volumes:` edit repeated.